Walking back from a lab meeting, a pharmacologist named Hana has six half-formed ideas about why her assay drifted. She knows that by the time she types them neatly, she will have lost three. The colleague she usually thinks aloud with is away at a conference.

Hana can speak to Claude instead of typing. Speaking suits two cases, and she has both. One is getting thoughts out of her head as quickly as possible. The other is processing her thinking out loud, the way she might with a colleague. In a Claude chat she clicks the microphone button, talks, and her words are turned into text in the message box. Speech is messier than typing, so she should check what Claude did with what she said.